**`mcp-client-2025-11-20` is valid for MCP tunnels**

`mcp-client-2025-11-20` is an MCP connector beta header, and it fulfills the header requirement for calling private Model Context Protocol (MCP) servers through an MCP tunnel from the Messages API. It has the earliest date of the three accepted values; `mcp-client-2026-09-15` and `mcp-client-2026-11-21` fulfill the requirement as well. MCP tunnels are in research preview on Claude Platform. Passed to `client.beta.messages.create` in the Python SDK, it looks like this:

```python
betas=["mcp-client-2025-11-20"]
```